The "We Are / We Are Not" framework and the tone matrix used by Tribe AI's Brand Voice plugin for Claude Cowork are kept together in one file, `voice-constant-tone-flexes.md`. Examples that show how types of content are transformed have their own file, `before-after-examples.md`. These two documents fill the `references/` folder of the plugin's enforcement skill, which is named `brand-voice-enforcement`.